**Who to contact about a wrong age in the Claude app**

*Question:* New to all this. The Claude app on my phone won't let me sign up because it says I'm too young, and that's wrong. Who do I ask for help?

*Answer:* Contact the appropriate support team for your device. The Claude mobile app shows that restriction when the App Store or Play Store has identified you as under 18, the minimum age for a Claude account. If you believe the store reported your age incorrectly, your device's support team is the route to take, because Anthropic does not have access to your app store account information and cannot change it.